**`vault_id:` and `session_id:` as parent keywords (Claude Managed Agents, Ruby SDK)**

`vault_id:` and `session_id:` play the same role in two beta update methods of the Ruby SDK for Claude Managed Agents: they name the parent of the object being changed. A credential's parent is its vault, and a resource's parent is its session. In both methods the nested object's own ID comes first, without a keyword, and the parent ID follows as a keyword argument.

```ruby
client.beta.vaults.credentials.update(
  credential.id,        # nested object, positional
  vault_id: vault.id,   # parent, keyword
  auth: {type: "mcp_oauth", access_token: "xoxp-new-...",
         expires_at: "2026-05-15T00:00:00Z",
         refresh: {refresh_token: "xoxe-1-new-..."}}
)

client.beta.sessions.resources.update(
  repo_resource_id,        # nested object, positional
  session_id: session.id,  # parent, keyword
  authorization_token: "ghp_your_new_github_token"
)
```